**Q: Bootstrapping the first workspace and federation rule**

*Chicken-and-egg problem: I'd like Terraform to create our workspace, service account, federation issuer and rule, but no federation exists yet to authenticate with. How do I do the first apply?*

Do it once at a terminal as an organization admin. Sign in with an organization-level scope:

```bash
ant auth login --profile admin --scope org:admin
```

That login makes `admin` the active profile, so the Anthropic Terraform provider's default block picks it up and can create those organization resources on the Claude API. Unset `ANTHROPIC_API_KEY` first if it's exported, since it wins over a login. The `admin` profile stays active afterward, so return to your usual one when you finish:

```bash
ant profile activate default
```